What Claude API prompt caching removes is the model's work of re-reading the prefix, the cached opening part of the prompt. It does not reduce what the client transmits. Each call still uploads the complete conversation, and the API handles all of that content again before the model starts. For an application with a long accumulated history, this upload and handling remain on every call regardless of cache hits, and a message thread is the separate feature aimed at them.